**What actually comes in the SonarQube plugin? I thought it was only an MCP server.**

An MCP Server is included, but it is one of six components. The SonarQube plugin that SonarSource lists in the Claude plugin marketplace includes:

- the SonarQube CLI
- an MCP Server
- skills
- hooks
- slash commands
- secrets scanning

Several of these have described roles. When Agentic Analysis is enabled, PostToolUse hooks run SonarQube analysis after every file edit; that feature requires SonarQube Cloud with it enabled in your organization's admin settings. The slash commands show things such as quality gate status and open issues in the terminal. Secrets scanning, according to SonarSource, checks the files Claude reads and the prompts you enter.